A developer testing a mail assistant asks it to watch for delivery updates, sees the agent write a new file, and wonders why no alert appears at once. He is about to restart the server.

In the email-agent demo from the Claude Agent SDK demos repository (anthropics/claude-agent-sdk-demos), that file is a listener, a TypeScript script tied to an event. The design describes what follows once the agent writes it:

1. The backend detects the new file through the file watcher.
2. `ListenersManager` loads the listener.
3. The listener is registered for its event, such as `email_received`.
4. The next email sync triggers it with the event data and a context object.
5. Its handler filters the email and calls context methods such as `notify` or `starEmail`.
6. The frontend receives the notification and displays it.

The developer should wait for the next sync to bring in an email that passes the handler's filter.